**The `roll-dice` skill's commands**

`roll-dice` is an example Agent Skill whose `SKILL.md` body tells the agent to run a command that generates a random number from 1 to a given number of sides. The body offers one command for bash and one for PowerShell:

```bash
echo $((RANDOM % <sides> + 1))
```

```powershell
Get-Random -Minimum 1 -Maximum (<sides> + 1)
```

In both, `<sides>` is a placeholder. The agent replaces it with the number of sides in the user's request, such as 6 for a standard die or 20 for a d20.